A process engineer wants to start digging into a weld failure this afternoon, but the write-up of the defect is still waiting for a signature from a manager who is travelling. He wonders whether everything has to stop.

Only part of it does. In the `root-cause-capa` skill of Anthropic's Claude for Manufacturing plugin, the `approval_state` of the source NCR (the nonconformance report) gates anything customer-facing, per `shared/contracts/ncr.md`. If the NCR is not `approved`, Claude is told to block three things: the 8D corrective action report, the customer-facing pack, and the redaction diff that shows what was removed for the customer.

The investigation itself may still proceed as a draft, since gathering evidence does not need to wait on sign-off. The engineer can have ranked candidate causes and the evidence appendix in draft, but nothing built on the unapproved finding goes further than that.